Priya is building a trip-planning assistant in Python on the Claude API, using Claude Sonnet 5.5 with a weather tool. After running the tool, her code rebuilds Claude's previous reply by hand. It copies the tool request, appends the visible text after it, and discards everything else.

That homemade reconstruction is the wrong approach when extended thinking (Claude's step-by-step reasoning before it answers) is used with tools. The follow-up request that carries tool results must contain the previous assistant turn exactly as it arrived: every `thinking`, `redacted_thinking`, `text` and `tool_use` block, unmodified and in the original order. Passing `response.content` straight through does this:

```python
messages = [
    {"role": "user", "content": question},
    {"role": "assistant", "content": response.content},
    {"role": "user", "content": [{
        "type": "tool_result",
        "tool_use_id": tool_block.id,
        "content": json.dumps(tool_result),
    }]},
]
```

Here `tool_block` is the `tool_use` block from `response.content`, and `tool_result` is what her weather function returned.